The AI diligence statement of the Claude Academy course "AI Fluency: Framework and foundations" discloses how AI was used in making the course. It says that Claude 3.7 from Anthropic assisted with structural development, resource and exercise design, and content drafting, critiquing, editing and rewriting. It also says that the human authors validated, edited and curated all AI-generated and co-created content, made every final decision about content and approach, and maintain responsibility for the content.